**Does Field monitor only follow Anthropic's own announcements?** It's a Claude agent, so I figured that it would stick to Claude news.

The search is much wider than that. Step one of the prompt in this Claude Managed Agents quickstart names arXiv, Hacker News, lobste.rs and what it calls the high-signal blogs: OpenAI, Anthropic, DeepMind and the well-known substacks. Anthropic's blog is one stop among several.

Two filters decide which posts are kept. A post has to match the topic that the agent was given, and it has to fall inside the lookback window, meaning the span of recent days being scanned. That window is 7 days by default.